**I heard there's a football management game called Manager 11 that was built with Claude. Was it a brand-new idea someone came up with once AI tools arrived?**

No, the idea is much older than that. Manager 11 is a football management game that Rye Smith first dreamed up as a teenager, and Smith kept returning to the concept for years afterward. Claude entered the story at a later point: the description of the Code with Claude session about the game says Smith kept coming back to Manager 11 "until Claude made it real." That statement about Claude's role is the session description's own claim.